# Glossary: five terms for self-hosting in Claude Managed Agents

**Environment type.** The value of `config.type` on an environment, which decides where an agent's tools execute. With `"cloud"`, the container is run by Anthropic. With `"self_hosted"`, it is run on your infrastructure. The agent loop remains on Anthropic's orchestration layer when you self-host, and tool inputs and outputs keep flowing to Anthropic's control plane.

**Environment ID.** An identifier of the form `env_...`, obtained by creating the environment. The Python SDK exposes the call under `client.beta`:

```python
client = anthropic.Anthropic()

environment = client.beta.environments.create(
    name="self-hosted", config={"type": "self_hosted"}
)
```

A session names the environment through `environment_id=env_...`, and that reference looks the same for both environment types.

**Environment key.** The credential a worker authenticates with. It begins with `sk-ant-oat01-`, is generated in the Console on the environment's page, and is supplied as `ANTHROPIC_ENVIRONMENT_KEY`. A Python worker hands it to two places: `AsyncAnthropic` takes it as `auth_token`, and `EnvironmentWorker` takes it as `environment_key`.

**Worker.** The process you operate once the environment and its key exist. The primary way to run one is the SDK's `EnvironmentWorker.run()`. The CLI command `ant beta:worker poll` is the alternative.

**Work queue.** The queue on Anthropic's side from which the worker collects work by long-polling. Because the worker always initiates the connection, traffic is outbound-only, and Anthropic opens no connection into your network.